The advisor tool has beta status on each of the three platforms that offer it:

- the Claude API
- Claude Platform on AWS
- Claude Models on Google Cloud (Anthropic managed)

It lets an executor model, which generates most of the tokens, ask a higher-intelligence advisor model for a plan or course correction mid-generation. Support is limited to select models, and the lists differ between platforms. For example, Claude Mythos 5.2 is listed on the Claude API but not on Claude Platform on AWS.